**Constructor option names in Python and TypeScript**

The constructor options of Claude's beta SDK browser and computer toolsets mean the same thing in both languages, and none can be changed after the instance is built.

| Python | TypeScript |
| --- | --- |
| `configs` | `configs` |
| `confirm` | `confirm` |
| `url_policy` | `urlPolicy` |
| `file_policy` | `filePolicy` |
| `tool_configs` | `toolConfigs` |
| `_browser_state` method | `browserState` |

The browser class accepts every row. The computer class accepts only `configs`, `confirm` and `tool_configs` / `toolConfigs`.